**Our engineers use Claude Code every day, and a few people have Claude Max subscriptions. Which of those can handle patient data once our Claude API organization is HIPAA-ready?**

Neither one is covered. HIPAA readiness is Anthropic's arrangement for processing protected health information (PHI) through eligible Claude API features, with a signed Business Associate Agreement (BAA) and a HIPAA-enabled organization. The Claude consumer plans, meaning Claude Free, Pro, Max, and Ultra, are excluded from it, and paying for a higher plan doesn't change that. Claude Code is excluded as well. For work that involves PHI, use the Claude API (`api.anthropic.com`) features that are eligible for HIPAA readiness, and confirm them against your signed BAA, which is the official source of truth for coverage.